**Processes, sessions and containers in the Claude Agent SDK**

Hosting an agent written with the Claude Agent SDK for Python depends on three terms that are easy to blur together.

A *process* is a single running Python interpreter that has the SDK loaded. The process is what talks to the Anthropic API.

A *session* is a single conversation. It consists of the prompt history, the tool calls and their results. The SDK writes this record to disk, and `resume=` continues the conversation from it later.

A *container* is a process packaged with its filesystem. It holds the agent code, the SDK, Node, and a location where sessions can live.

The first term marks a real architectural difference. In in-process SDKs such as the OpenAI Agents SDK and Google ADK, an agent is an object that you instantiate inside your web server. A Claude Agent SDK agent is a process instead. Isolation becomes trivial as a result, because one container equals one blast radius. The cost is that hosting turns into a distributed-systems problem, where a pip install is no longer the whole answer.

That problem breaks down into four jobs, and every deployment has to perform all of them, whatever the host:

1. **Spawn.** Start a container when work arrives.
2. **Route.** Deliver each request to the container that owns the request's session.
3. **Lifecycle.** Kill containers that sit idle and restart those that crash.
4. **Persist.** Keep session transcripts so that a restart does not lose the conversation.

Two of the jobs concern containers directly (spawn and lifecycle), and two exist because of sessions (route and persist). A session belongs to a particular container and is stored on disk, which is why requests need directing and transcripts need preserving.